**`session.thread_status_rescheduled` and `session.thread_status_terminated` as error signals**

`session.thread_status_rescheduled` and `session.thread_status_terminated` are the session-stream events that follow the two classes of thread error in Claude Managed Agents (beta) multiagent sessions. The first means the thread hit a retryable error and is rescheduling. The second is sent after an unrecoverable error, but it is not exclusive to errors: archiving a thread, among other causes, produces it too. Each event names the affected thread through `session_thread_id` and `agent_name`. A terminated event by itself does not establish that anything went wrong.